A developer for an online tutoring company has written a class that reacts to audio changes in Zoom lessons, and she holds the object that controls audio. The two are not yet connected, and she also needs to silence a noisy student.

Both jobs belong to step 3 of the Zoom Windows Meeting SDK pattern, described in the Zoom plugin's architecture guide in Anthropic's knowledge-work-plugins repository. The listener is registered with `controller->SetEvent(listener)`, and then the controller's methods are called.

```cpp
IMeetingAudioController* audioCtrl = meetingService->GetMeetingAudioController();
audioCtrl->SetEvent(new MyAudioListener());
audioCtrl->MuteAudio(userId, true);
```

Here `MyAudioListener` is her class, derived from the audio event interface `IMeetingAudioCtrlEvent`. `SetEvent` attaches it to the controller, and `MuteAudio` acts on the user identified by `userId`. The guide says every feature of the SDK follows this same order of registering the listener and then calling methods.